A crossword-hint service runs on the Claude API today, and a partner wants the same product on Microsoft Foundry (hosted on Anthropic). Its hand-written retry after refusals relies on a token to avoid re-caching a long clue database at full price. Will the set of eligible models shrink?

It won't. That mechanism is fallback credit, a Messages API beta, and four platforms have an identical model list for it: the Claude API, Microsoft Foundry (hosted on Anthropic), Claude Models on Google Cloud (Anthropic managed), and Claude Models on Google Cloud (Google managed). The list is:

- Claude Fable 5.2, 5.1, and 5
- Claude Mythos 5.2 and 5.1
- Claude Opus 5.6, 5.5, and 5
- Claude Sonnet 5.6 and 5.5

Microsoft Foundry (hosted on Azure) has a shorter list, so confirm which hosting the partner uses. On the Google managed platform, the token is also bound to your caller identity.